**Preparing a browser-only web app for Sign in with Claude**

A note-taking site made entirely of browser code needs one structural change before it can offer Sign in with Claude, which is currently a beta service: it needs a back end, a server that its developers run. The token endpoint doesn't support CORS, so a browser-only app adds a server and registers as a confidential client. The Claude Console does list browsers under **Public client**, but that isn't the choice to make here.

With the server in place, and a client secret as the chosen credential, the setup goes like this:

1. In the Console's creation form for the OAuth app, set **Authentication mode** to a confidential client.
2. End the form with **Continue**, then **Skip for now**. Client authentication comes afterward. Only a public client ends with **Create**.
3. Copy the client ID from the new app's page.
4. Add the homepage on the **Appearance** tab, click **Save changes**, and upload the logo.
5. Open the **Client authentication** tab, click **Create client secret**, and follow the prompts.
6. Copy the secret right away, since the Console won't display it a second time.

The two copied values need different handling. The client ID is public. The client secret stays on the back end and out of source code, including the code that ships to the browser.

The server sends the secret in the request body, in a field named `client_secret`. That field replaces `client_assertion_type` and `client_assertion`, the fields used by the alternative method, a signed JWT. If the server's OAuth library sends credentials through HTTP Basic authentication, change that setting, because Basic authentication isn't supported.